**Turning Claude Desktop SSH settings into a terminal command**

Three fields in a Claude Desktop SSH connection's settings map onto a command you can run on your computer (in PowerShell on Windows). Say **SSH key (optional)** holds `~/.ssh/id_ed25519`, **SSH port** holds `2222`, and **SSH host** holds `devbox`. The key follows `-i`, the port follows `-p`, and the host comes at the end. A blank key or port field means its flag is left out entirely. With all three filled in, the test is this `ssh -v` command:

```bash
ssh -v -i ~/.ssh/id_ed25519 -p 2222 devbox
```